Project Glasswing was announced by Anthropic as its urgent attempt to put the strong cybersecurity capabilities of Claude Mythos Preview, then its newest frontier model, to use for defensive purposes. A technical blog post accompanied the announcement. In both, Anthropic described how AI models are rapidly reducing the resources, time and skill required to find and exploit vulnerabilities in software.